Oskar develops a study aid for biology students. He wants Claude's online lookups to draw on one trusted site only, and he has been discarding results from other sites in his own code after they come back.

The `allowed_domains` field of Claude's built-in web search tool in the Claude API does this at the search itself: it limits searches to the specific domains listed. Oskar adds it to the tool's schema alongside `type`, `name` and `max_uses`. In Python:

```python
web_search_schema = {
    "type": "web_search_20250305",
    "name": "web_search",
    "max_uses": 5,
    "allowed_domains": ["nih.gov"]
}
```

With this schema in the `tools` array of his API call, searches are restricted to nih.gov. His organization must enable the Web Search tool in the settings console at https://platform.claude.com/settings/capabilities before using it.